Nadia, a freelance web developer, starts a long multi-step job in Claude's desktop app late in the afternoon. She suspects that she will run out of her usage allowance before it finishes, and she is about to set an alarm so that she can get it going again by hand once the allowance returns.

If the job is a workflow in the desktop app's Code tab, the alarm isn't needed. Claude Code 2.1.323 (November 12, 2026) changed workflows in the Code tab to pause at a usage limit and to continue after the limit resets.

So when Nadia's workflow stops at the limit, it is paused, and it picks up once the reset has happened. The limit itself still applies, and no work proceeds during the pause. The change was reported specifically for workflows in the desktop app's Code tab.